# Design note: an admin tool action for removing Claude Tag Slack channels

**Scope.** The action wraps one beta organization endpoint of the Claude API, `DELETE /v1/organizations/claude_tag/slack_channels/{id}`, which removes a Slack channel from Claude Tag. Because the deleted data cannot be restored, the tool asks the operator to confirm before it sends the request.

**Input.** The endpoint takes a single path parameter, `id`, a string containing the channel's identifier. Such identifiers begin with `slch_`, so the tool rejects any input without that prefix before making a call.

**Unsupported targets.** The API returns 400 when the target is a group direct message. It does the same when the channel holds configuration that this API does not manage. The tool mentions both possibilities when it reports a 400.

**Error reporting.** The tool displays the HTTP status next to the value of `error.details.error_code` from the response body, since one status can carry several codes.

| HTTP status | `error.details.error_code` |
|---|---|
| 400 | `slack_channel_enabled` |
| 403 | `api_key_scope_missing` |
| 403 | `claude_tag_writes_not_enabled` |
| 403 | `compliance_configuration_restricted` |
| 403 | `organization_level_scoped_api_key_required` |
| 409 | `slack_channel_set_up_settings_conflict` |

A bare "403" would leave the operator guessing among four codes, so the exact string is always shown. The 409 gets its own branch, keyed on `slack_channel_set_up_settings_conflict`. A fallback branch handles the general HTTP errors, which any Claude API method can return in addition to these.